With an `env_...` ID and a fresh key saved, the developer of a brewery's batch-tracking agent considers the setup done. Nothing on the brewery's server is running yet, though, and he can't see what would execute the agent's commands there.

The missing piece is a worker, and he has to run it himself. In Claude Managed Agents, a `self_hosted` environment moves tool execution to his infrastructure, and Anthropic never dials into his network. A process on his side must long-poll Anthropic's work queue.

There are two ways to start one. The primary path is the SDK class `EnvironmentWorker`, whose `.run()` method polls, dispatches and executes tools until cancelled. The alternative is the CLI:

```
ant beta:worker poll
```

The environment key (`sk-ant-oat01-...`, generated on the environment's Console page) is provided as `ANTHROPIC_ENVIRONMENT_KEY`. Sessions then name the environment through `environment_id=env_...`.